**Q: I'm an accountant, and I can't use a number unless I can see where it came from. I assume Campfire's AI chat just gives you an answer with nothing behind it?**

A: That assumption is mistaken, going by Anthropic's case study on Campfire. Ember AI, the Claude-powered chat interface in Campfire's accounting platform, explains its logic and reasoning, shows its work, and provides source data. The case study calls this "a critical requirement for accounting professionals." Ember AI handles natural language queries of financial data, audit support, and flux analyses (reviews of how figures fluctuate between periods) with detailed commentary.